When an agent trying to join a Zoom CoBrowse SDK session sees `Pin not found` or `Cobrowse code not found`, one described cause is a UI that displays two PINs: one from the backend or session record, another from the SDK event. Having two PIN values in this way is ranked as the most common integration mistake by the troubleshooting guide in the cobrowse-sdk skill of the Zoom plugin for Claude.